**First running result: what to leave out**

A call's first running result, the `tool_result` with `"status": "running"` that makes the call async on the Claude API, should be brief. Two kinds of content don't belong in it. One is the work's output: anything that reads like a final outcome can lead Claude, on a model that supports async tools, to treat the call as finished, so output goes in late results sent afterward. The other is text from sources outside your control. "Started job 12. The tests are still running." is a suitable length.